**`claude_proj_` and `chan_` IDs**

`claude_proj_` begins the ID of a classic project, the kind that bundles chats. Upgrading a classic project creates a project with its own `chan_` ID, and the classic project holds on to its `claude_proj_` ID. Reports from Claude Platform's Usage and Cost Analytics API (beta, header `analytics-usage-cost-2026-08-24`) can therefore list the project under both. A `claude_project_ids` filter for an upgraded project needs one entry for each ID.